**Whose login does it use?**

Gustavo looks after sign-in for his firm's business applications. An nCino administrator asks to connect Claude to their environment, and Gustavo has a form field to fill in: which identity the connection uses, and by what method it authenticates.

For the nCino MCP, the Claude marketplace connector that links Claude to an nCino environment, the identity is the user's own nCino identity. Authentication goes through OAuth 2.0, the authorization protocol, with two named features: dynamic client registration and PKCE.

His entry can therefore read:

- Identity: the administrator's nCino identity
- Protocol: OAuth 2.0
- Features: dynamic client registration and PKCE

The administrator adds the nCino MCP to Claude and authenticates through that OAuth 2.0 flow. Once connected, they can ask Claude questions such as which sandbox orgs they can access.